**Why per-group artifact rows can overlap**

One member who held two RBAC (role-based access control) groups during the same UTC day is attributed to both of them in per-group artifact analytics from the Claude API, so rows for different groups can cover the same user's activity and do not divide it exclusively. This happens with `group_by[]=rbac_group_id` on Get Artifact Activity (`/v1/organizations/analytics/artifacts`). Breakdowns per surface and per member use the same optional parameter, with `product` and `user_id`, and `group_by[]` holds up to 100 entries.